Uploading a new version of a desktop extension that already exists and is owned by the organization appears in the Compliance API feed (`GET /v1/compliance/activities`) as `desktop_extension_version_uploaded`. The upload of a desktop extension itself, whether an admin does it globally or an org owner does it with organization scope, is `desktop_extension_uploaded`. Deletion at either of those two scopes is recorded as `desktop_extension_deleted`.